Policy-redraft is the third link in a chain inside Anthropic's regulatory-legal plugin, part of the anthropics/claude-for-legal repository. Gap-surfacer finds the gap between a rule and a policy. Policy-diff names what needs to change. The policy-redraft skill then takes the next step and produces a marked-up redraft of the affected policy section, described in the skill as "small, specific, flagged", as a first draft for the policy owner's review.